A patent agent named Osei is deciding whether a legal plugin matches his workload, which includes writing the claims in new applications.

The ip-legal plugin in Anthropic's claude-for-legal repository does not do patent claim drafting, and its cold-start interview, the setup run on first install, says so. Part 1 of that interview offers these practice areas:

- **Trademark**: clearance, prosecution, enforcement, brand watch
- **Patent**: FTO (freedom to operate), infringement triage, portfolio maintenance
- **Copyright**: registration, DMCA, licensing, fair use triage
- **Trade secret**: classification, misappropriation response, policy
- **Open source**: license compliance, copyleft obligations, outbound OSS
- **All of the above**

The patent entry carries the note "Not claim drafting — this plugin doesn't go there." Osei can select patent for his FTO, infringement triage and portfolio maintenance work, but his claim drafting stays outside the plugin.